Building a log dashboard for a catering-quote assistant, a developer wants each S3 delete labeled with the job that caused it. The Terraform setup for Enterprise Frontier Safeguards (EFS) on Claude Platform gives every IAM role fixed source identities, names that say what a session is doing. For the retained-data roles they are:

- ingest: `anthropic-efs-ingest`
- read: `anthropic-efs-read`
- media-erasure: `anthropic-efs-purge`
- verify: `anthropic-efs-verify`
- maintenance: `anthropic-efs-maint-manifest`, `anthropic-efs-maint-rewrite`, `anthropic-efs-maint-reclaim` and `anthropic-efs-maint-backstop`

To get these into logs, turn on CloudTrail data events for the bucket. Each delete a role makes is then recorded in an event naming both the role and its source identity. The dashboard will have one gap: files removed by lifecycle expiry don't appear in those events.